**Q: Which engine functions does Claude Code's sec-default mod actually call?**

The sec-default mod, Claude Code's security default for organizations, uses a short list of calls on `$`, the object each hook receives. It calls `settings.read`, `session.info` and `ui.log`, the last for the debug log and for the one line a person reads when something held over a plugin of theirs. For `forceHotReloadPrompt` it calls `ui.ask`, `store.get`, `store.set`, `fs.read` and `fs.write`. It calls `tool.check`, `fs.stat`, `fs.list` and `env.get` to tell whether a mod repeats a call or writes a settings file or a listed mod, and whether the plain prompt (an ask that names nothing and that no host answers) holds. It continues to the `append` tier with `next.to`, which only a plugin in a managed tier may do.